When you aren't sure which project the gcloud CLI is using while setting up Claude Models on Google Cloud (Anthropic managed), ask it directly:

```bash
gcloud config get-value project
```

To choose the project, run `gcloud config set project my-project-id` with your project ID in place of the placeholder. The project set in gcloud can differ from the one the Python SDK client calls, because the client reads its project ID from `ANTHROPIC_GOOGLE_CLOUD_PROJECT`.